**Seeing when Claude calls an MCP tool**

Debug logging can show each time an agent calls a tool from a Model Context Protocol (MCP) server, which connects agents to external services. With the Claude Agent SDK, go through the content blocks of every assistant message: `message.content` on an `AssistantMessage` in Python, or `message.message.content` in TypeScript. Apply the condition below to each block and print the names that match. The blocks that pass are those whose name begins with `mcp__`.

```python
hasattr(block, "name") and block.name.startswith("mcp__")
```

```typescript
block.type === "tool_use" && block.name.startsWith("mcp__")
```